Finance professionals already own discounted cash flow (DCF) templates, and what they need is help with firm-specific pain points, solved one at a time. That is the view of Michael Sakowski, co-founder of Crunched, as quoted in Anthropic's case study. Crunched's Claude-based Excel analyst is accordingly delivered through forward-deployed tailoring, in which the product is adapted to the modeling and data integration needs of each customer firm.